A product still running a Claude 4-numbered model can have customers pay for its Claude API usage if the model is `claude-haiku-4-5-20251001`, `claude-sonnet-4-6`, `claude-opus-4-5-20251101`, `claude-opus-4-6`, `claude-opus-4-7`, or `claude-opus-4-8`. The same holds for `claude-mythos-preview` and for the 5-numbered `claude-haiku-5-5`, `claude-sonnet-5`, `claude-sonnet-5-5`, `claude-sonnet-5-6`, `claude-opus-5`, `claude-opus-5-5`, `claude-opus-5-6`, `claude-mythos-5`, `claude-mythos-5-1`, `claude-mythos-5-2`, `claude-fable-5`, `claude-fable-5-1`, and `claude-fable-5-2`. Together these are the supported models of Linked billing, the beta feature that bills requests to a linked customer's Claude organization.